**Building an allowlist of models for refusal takeover**

A configuration check can compare a model ID against fourteen entries before enabling takeover of refused turns. Three are Mythos models (`claude-mythos-5-2`, `claude-mythos-5-1`, `claude-mythos-5`) and three are Fable (`claude-fable-5-2`, `claude-fable-5-1`, `claude-fable-5`). Sonnet adds `claude-sonnet-5-6`, `claude-sonnet-5-5` and `claude-sonnet-5`. Opus contributes `claude-opus-5-6`, `claude-opus-5-5`, `claude-opus-5` and `claude-opus-4-8`, and the last entry is `claude-haiku-5-5`. These are the models supported by refusal and fallback handling in Resumable Messages, a beta enabled with `resumption-2026-10-08`.